An amateur astronomy club's app plans a season of telescope sessions over several chat turns. Claude Sonnet 5 does the work and consults Claude Opus 5.6 for strategy. The developer is trying to decode an unreadable field before sending the conversation history back.

No decoding is needed. The app uses the advisor tool (Messages API, beta header `advisor-tool-2026-03-01`), in which the working model, called the executor, gets guidance from a stronger advisor model. With `claude-opus-5-6` as the advisor, the advice arrives encrypted:

```json
{
  "type": "advisor_tool_result",
  "tool_use_id": "srvtoolu_abc123",
  "content": {
    "type": "advisor_redacted_result",
    "encrypted_content": "EqQBCkYIBRgCIiQ5ZjE0N2M2OC0yYWIxLTRkZTktYjA3ZC1hZTUyMzkxYjhkMmU..."
  }
}
```

The application cannot read `encrypted_content`. Its job is to include this block, exactly as received, in the assistant content of later requests. The server handles decryption and puts the advice into the executor's prompt.